**The Run step uses the full eval**

The Run step of the `/claude-api hillclimb` loop executes the full eval on the Claude-powered app in every round. Full means every case, at the chosen rep count, where reps are repeated runs of the same case. The reason is comparability: when the entire set is run each round, every score in the history can be compared directly with every other.